**Why does the compiler reject `MessageCreateParams { ... }`? I only want to add a system prompt.**

Struct literals don't compile with the Claude API Rust SDK (the `anthropic` crate, in beta), so that syntax fails whichever fields you fill in. Optional fields are set through methods instead, and each setter has the same name as its field. A system prompt therefore goes through `system`:

```rust
use anthropic::types::messages::{MessageCreateParams, MessageParam};

let params = MessageCreateParams::new(
    "claude-opus-5-6",
    [MessageParam::user("What is the capital of France?")],
    16000,
);
let params = params.system("Be brief.");
```

Types that have several required fields offer a builder as well: start with `builder()` and finish with `build()`.